A JSON object whose `type` is `"tunnel_certificate"` and that carries the timestamps `archived_at`, `created_at` and `expires_at`, along with `id`, `fingerprint` and `tunnel_id`, describes a tunnel's certificate in the Claude API. Timestamps look like `2019-12-27T18:11:19.117Z`. This is the shape of the 200 response from Archive Tunnel Certificate, `POST /v1/tunnels/{tunnel_id}/certificates/{certificate_id}/archive`, an endpoint of the Tunnels API, which is a research preview requiring `anthropic-beta: mcp-tunnels-2026-06-22`.